**Q: I added one tool halfway through a chat, and the model that had refused earlier ran again. Staging and production workspaces don't share the behavior either. Why?**

You're seeing the matching rules for sticky routing, the part of Claude API server-side fallback (beta) that sends a conversation's later requests directly to the fallback model that answered before. To match, a request that sets `fallbacks` has to name the same model and begin with the same `system`, `tools` and messages. Your new tool changed `tools`, so the match was lost.

The scope is a single workspace, which explains the second observation. A request that continues a message thread is outside it altogether: it neither starts sticky routing nor uses it. Even a matching request gets it only on a best-effort basis.